Health metrics, an investigation, investigation alerts and investigations are the subjects named in four tools of a Claude marketplace plugin for Rapid7 data. Three of the identifiers mention investigations and one mentions health metrics:

```
mcpidrcore.mcp_idr_core_list_investigations
mcpidrcore.mcp_idr_core_get_investigation
mcpidrcore.mcp_idr_core_list_investigation_alerts
mcpidrcore.mcp_idr_core_get_health_metrics
```

Together these make up the whole `mcpidrcore` group of the Rapid7 Platform MCP plugin, whose remaining six tools use a different prefix, `mcplogsearch`.